**What decides whether Claude can send mail or Teams messages**

Whether Claude can send an email, manage a draft or calendar event, work with a file, or send a Teams message from Claude Desktop on third-party inference depends on which write scopes have been approved in Microsoft Entra. The choice of Microsoft 365 connector doesn't rule these out, since the remote (Anthropic-hosted) and local (built-in) connectors both support them. An organization on the remote connector approves the scopes on Anthropic's connector app and can govern the operations through Microsoft Entra or `toolPolicy`. Collectively these operations are called write actions.